Custom-role endpoints in the Claude Admin API number exactly three, and every one is a `GET`:

```
GET /v1/organizations/rbac_roles
GET /v1/organizations/rbac_roles/{rbac_role_id}
GET /v1/organizations/rbac_roles/{rbac_role_id}/permissions
```

They read an organization's custom roles and the permissions each role grants. Only Claude Enterprise (claude.ai) organizations have them. The roles themselves are managed in claude.ai organization settings, and the API cannot change them.